Every new request in a back-and-forth exchange with the Claude API can read all the earlier turns from cache as one prefix. To get that reuse, mark the end of the history each time a turn is added: take the newest turn, find its final content block, and attach `cache_control` to it. This is the multi-turn placement pattern for prompt caching.

```json
messages[-1].content[-1].cache_control = {"type": "ephemeral"}
```